A telecom operator's network team provisions new hosts with IPv6 only, and a developer there is placing a service that rules on staff conversations with Claude onto one of them. For this service the default has to change.

Inference hooks, available only to Claude Enterprise organizations, let Anthropic post each governed request to your AI security server and wait for an allow or deny verdict. The endpoint host must have an IPv4 address. A dual-stack host is fine, but Anthropic uses the IPv4 address even when the host also has IPv6 addresses, so the server has to be reachable that way.

The URL has its own limits. One whose host is an IPv6 address is refused, and so is one whose host is `localhost`. The developer should request a public IPv4 address for the host and give the administrator an `https://` URL on a domain the operator controls.